**Does the HIPAA configuration cover our third-party Claude Desktop deployment?**

*Question:* We run Claude Desktop on a third-party platform. Do I follow the same Cowork (local mode) HIPAA steps as everyone else?

No. The HIPAA configuration, an organization setting on Claude Enterprise plans for organizations that handle protected health information and have a Business Associate Agreement with Anthropic, doesn't apply to Claude Desktop on third-party platforms. The setup for Cowork (local mode), meaning Cowork running as a local session in Claude Desktop, is about preparing computers for that configuration, so it isn't your starting point. Administrators of a third-party deployment should begin with Anthropic's Legal and compliance documentation instead.